**I thought Anthropic only had Python and TypeScript SDKs. What do I use from other languages?**

Anthropic publishes SDK repositories on GitHub for eight languages, so the list is longer than those two. The repositories are:

- Python: `anthropics/anthropic-sdk-python`
- TypeScript: `anthropics/anthropic-sdk-typescript`
- Java: `anthropics/anthropic-sdk-java`
- Go: `anthropics/anthropic-sdk-go`
- Ruby: `anthropics/anthropic-sdk-ruby`
- C#: `anthropics/anthropic-sdk-csharp`
- PHP: `anthropics/anthropic-sdk-php`
- Rust: `anthropics/anthropic-sdk-rust`

All eight follow the pattern `anthropic-sdk-` plus the language, with C# spelled `csharp`. Put `https://github.com/` in front of a name to get its URL, as in `https://github.com/anthropics/anthropic-sdk-rust`. These repositories are where to confirm an exact class, method, namespace or field name for your language.